**Q: I've written plenty of FHIR by now, so I wrapped an Encounter's `class` in a `coding` array like the other coded fields. That's the R4 shape, isn't it?**

It isn't. The resource examples reference in the `fhir-developer` skill of Anthropic's Claude for Healthcare plugin notes that Encounter's `class` uses a Coding directly, not a CodeableConcept. The `system`, `code` and `display` therefore sit directly in `class`, with no `coding` array around them. The reference lists `status` and `class` as the required fields of an R4 Encounter, while `subject` and `period` are optional (0..1).

```json
{
  "resourceType": "Encounter",
  "status": "in-progress",
  "class": {"system": "http://terminology.hl7.org/CodeSystem/v3-ActCode", "code": "AMB", "display": "ambulatory"},
  "subject": {"reference": "Patient/123"},
  "period": {"start": "2024-01-15T09:00:00Z"}
}
```